A database-migration agent works through hundreds of tables, and the Claude API clears out old material on its side to keep the context manageable. Its developer wants to keep Claude's earlier reasoning valid and considers mirroring each server-side cleanup in the locally stored history so the two copies match.

No mirroring is needed for validity. Preserved thinking reuses replayed `thinking` blocks after a prefix check confirms that the conversation before them is unchanged, and that check runs on the request as the application sent it. Whatever the API itself adds or rewrites does not count as an edit. That covers server-side compaction, context editing, thinking clearing and text the API injects. When investigating dropped reasoning in this agent, rule those features out and examine what the client changes between requests, using captures taken at the HTTP layer.